**I ran both preserved-thinking scripts against our captures. Which output can go into the team's status update?**

Only the probe's. The `--json` output of `drop_block_probe.py`, which replays captured requests against the Claude API to see whether `thinking` blocks survive on models such as Claude Opus 5.5, can be shared after you search it for any part of your key or token. The output of `prefix_diff.py`, which compares consecutive captured requests, should stay private. Its attribution lines quote the content that changed, as in this line:

```text
messages[2] (user) content[1] (text) removed: {"text":"<reminder>Answer in one sentenc...
```

With real captures, text quoted this way comes from actual conversations.